The slack-gif-creator skill, Anthropic's toolkit for animated Slack GIFs, includes no pre-built graphics, but it does cover images that a user uploads. It tells Claude to load such an image with PIL and work with it, interpreting from the user's request whether the image should be used directly or serve only as inspiration.

```python
from PIL import Image

uploaded = Image.open('file.png')
```